A backend engineer on a Mac added `export DATABASE_URL=...` to `~/.zshrc`, but the migration command Claude runs in Claude Desktop's Code tab reports that the variable is empty.

On macOS or Linux, when a variable exported in `~/.zshrc` or `~/.bashrc` is missing or wrong in a command Claude runs, try these steps in order:

1. Start a new session and ask Claude to rerun the command.
2. Quit and reopen Desktop, then start a new session.
3. If the value is wrong, check whether the variable is also set in a saved environment or the local environment editor. Change it there and start a new session.
4. Add the variable to a saved local environment and start a new session from it.

`PATH`, `CLAUDE_CONFIG_DIR`, and `API_TIMEOUT_MS` have their own instructions in place of step 4. Before v2.1.304, Claude Code doesn't pass exported variables to commands at all.